**I work at a nonprofit and can't code at all. Reading about Prosper Global, I assumed the Claude benefits went only to their technical people. Is that so?**

No. In Claude's customer story on Prosper Global, a global humanitarian organization, staff without developer skills are named specifically as people who gained from it. Emily Joy, a director on Prosper Global's corporate partnerships team, said those staff "are now able to run reports and get those questions answered that they would not have been able to self-serve before." In her account, they now run the reports themselves with Claude. Joy's remark appears in the story as part of the gains that reached beyond the team handling community feedback.